The week before a product launch, a meal-kit company's repository is under a code freeze. The lead developer still wants an estimate of the work needed to move the support bot to Claude Fable 5.2, and she had started searching files by hand for risky request settings.

The `/claude-api` command lets Claude do that survey without changing the project:

```text
/claude-api list what breaks moving to claude-fable-5-2. Don’t edit code.
```

This version reports what would break and tells Claude to leave the code alone, which suits the freeze. Once the launch is over, the same command can migrate the existing project:

```text
/claude-api migrate this project to claude-fable-5-2
```

In both prompts, `claude-fable-5-2` is the model ID for Claude Fable 5.2.